Server-side fallback is a beta feature that has the API retry a refused request on another model. It's available on the Claude API and on Claude Models on Google Cloud (Anthropic managed). To use it, send the `fallbacks` field on `beta/messages/create` together with the beta header `server-side-fallback-2026-07-01`. The supported models are `claude-fable-5-2`, `claude-mythos-5-2`, `claude-fable-5-1`, `claude-mythos-5-1`, `claude-fable-5`, `claude-opus-5-6`, `claude-opus-5-5`, `claude-opus-5`, `claude-sonnet-5-6` and `claude-sonnet-5-5`.